Telling one agent from another is the job of per-agent users when Keycloak is the authorization server for self-hosted Claude Managed Agents, since Keycloak never verifies the `agent_id` in a grant. Subagents need separate users too, and none of these users belongs to a group. The tie between a user and its agent is a link to the deployment's provider, in which **User ID** carries the grant's `sub` and **Username** carries the agent ID. That link is made on the **Identity provider links** tab.